When Claude declines a request, an application has to decide how to respond, and the guidance on handling is organized by the kind of refusal. The kind is expressed as the refusal category, which takes one of several values. To learn the scope of a given value, the models that can return that value, and the handling it calls for, read Refusal categories, a reference page in the refusals and fallback documentation for Claude Platform.